Two tool names, `create_resource` and `get_resource_status`, make up the whole tool list on one plugin page of the Claude marketplace at claude.com. That page promises supplemental resources and differentiation support for any topic, skill or standard, generated when a user asks Claude. Both tool names belong to the listing for Diffit, the plugin with the tagline "Quality, classroom-ready resources for anything."